**We pin everything with `==` for reproducible builds, but the upgrade examples I've seen for the Anthropic Python package use `>=1,<2`. Must we give up exact pins?**

You can keep them. Reaching the `anthropic` Python SDK 1.x does require rewriting the `anthropic` requirement, but the new line should follow the style that the dependency file already uses:

| Existing style | Requirement for 1.x |
|---|---|
| Range | `anthropic>=1,<2` |
| Compatible release | `anthropic~=1.0` |
| Poetry compatible release | `^1.0` |
| Exact pin | `anthropic==<latest 1.x>` |

For your project, the last row applies. Run `pip index versions anthropic`, take the newest 1.x release that it lists, and put that number after `==`.